Raj, a network engineer, is asked to sign off on letting Claude Tag reach any host from a Slack channel. His question is whether "any host" includes machines on the company's internal network.

The proposed change is a `*` domain entry, which allows every host for requests through Agent Proxy on the ports it lists. The answer depends on where the proxy runs.

* **Anthropic-hosted environment**: private and internal network addresses and cloud metadata endpoints remain blocked even with `*` active.
* **Self-hosted Agent Proxy**: it refuses session requests to link-local and known cloud metadata addresses, but it does connect to private address ranges.

Raj's company runs the self-hosted Agent Proxy, so private ranges aren't refused for its sessions. He reviews which hosts sessions reach through that proxy before anyone adds `*`.